When a class describing Claude's JSON output sits inside another class, it needs a modifier before the Claude Java SDK's structured outputs helper should be given it. The alternative is to move it out and declare it at top level. Those are the two accepted forms for a class supplied as in `.outputConfig(ContactInfo.class)`, and for the nested one the required keyword is `static`:

```java
static class ContactInfo {
    public String name;
    public boolean demo_requested;
}
```